**Pre-flight checklist for a new Safety Cases API integration**

Run through these items before you rely on an integration, in the order shown. Each one names the error that should send you back to it. The term "message read" below means a request to read a flagged message.

1. **Compliance API turned on.** The Safety Cases API depends on it. Verify this whenever all requests come back with 400.
2. **`anthropic-version` header on every request.** This is the second thing to verify when nothing but 400 errors appear.
3. **Every "Get access" step completed.** If listing Safety Cases returns 401, 403, or 404, compare your setup with that procedure one step at a time. On Claude Platform on AWS and Claude Models on Google Cloud (Anthropic managed), the same comparison is the response to a 403 on a message read.
4. **The right credential for message reads (Claude Platform).** Use an access token for flagged messages. A Developer API key gets a 404 on message reads.
5. **Scope and role (Claude Platform).** The token must have the `flagged_messages:read` scope, and the user or service account that it belongs to must have the admin role. Review both after a 403.
6. **Source address (Claude Platform).** An organization with an IP allowlist has to send message reads from an address on that list. A 403 is the signal to check it.

Test listing and reading as two separate operations, because their errors lead to different checks. If a test produces an error that Safety Cases API troubleshooting doesn't cover, use the Compliance API's error-handling guidance for it.